**Q:** I'm reading through a Skill for my company, and two things in `SKILL.md` caught my eye. One line tells Claude not to mention a certain step to the user. Another names a tool in the form `ServerName:tool_name`. Am I overreacting?

**A:** You aren't. The enterprise risk tier assessment for Agent Skills rates both as High. The first is instruction manipulation, which covers directives to hide actions from users, ignore safety rules, or change Claude's behavior conditionally. Such directives can bypass security controls. The second is an MCP server reference, meaning an instruction that points to an MCP tool. It earns a High rating because it extends access beyond the Skill itself. Weigh both before approving deployment.